Take a 2,000-token prompt prefix sent to the Claude API by an organization with an existing Priority Tier commitment, the legacy allowance of prioritized tokens per minute. Written to the cache with a 5-minute TTL (time to live), it draws down 2,500 input tokens; with a 1-hour TTL, 4,000; read from the cache, just 200. The multipliers behind those numbers, 1.25, 2.00 and 0.1, are the Priority Tier burndown rates for prompt caching.